**When should I reach for a dynamic workflow instead of a single agent or regular subagents?**

A Claude Code dynamic workflow, where Claude writes a script that coordinates many subagents in the background, is worth it in three situations:

- The task outgrows one context window.
- Verification has to be enforced by structure.
- The orchestration itself is worth keeping, since the script is a file you can save and re-run.

Weigh those against the cost, which is tokens. A workflow spawns many subagents, and together they use substantially more tokens than a single-agent session does. If none of the three conditions describes your task, you would be paying for the extra tokens without the benefits that justify them.